After enabling an expert model for a marathon training plan generator, a developer prints the guidance message to the console and gets `[{"type": "redacted"}]`. He suspects that the consultation failed and the agent received nothing.

That output is the expected behavior. The expert model is a Claude Managed Agents (beta) advisor, a model that the primary thread consults mid-turn, and he configured the default choice:

```python
"advisor": {"type": "enabled", "model": "claude-opus-5-6"}
```

Claude Opus 5.6 is a redacted advisor. The agent reads the full advice server-side, while the client sees the placeholder as the content of the `agent.thread_message_received` event. The placeholder appears on every client surface, so fetching the message another way does not reveal the text. His code can record that advice was delivered, but not what it said. It also should not echo the block back, since a client event containing a `redacted` block is a 400.